To give Claude access to their work context, users pick a recommended tool and click one of two buttons, according to Anthropic's getting-started instructions from July 14, 2025. "Install" is the button for desktop extensions, while "Connect" is the one that authenticates. People who want to look through featured tools can also visit anthropic.com/partners/mcp. The recommended tools and these buttons are found in the Claude connectors directory, located at claude.ai/directory.